An operations coordinator at a manufacturer has a questionnaire saved as a Word file and wants it to become a reusable form in BigID without retyping it. His colleague in another office wants a form too, but she has nothing written down yet.

One skill in the BigID plugin for Claude covers both cases. `bigid-create-assessment-template` builds and creates a brand-new BigID PIA custom template, which is the reusable form definition. It accepts an uploaded Word, Excel or PDF document as its starting material, so the coordinator uploads his Word file. When no document is provided, the skill works by interviewing the user, which is the route his colleague takes. Either way, the result is a new template in BigID.